Abency is a plugin listed in the Claude marketplace at claude.com/marketplace/plugins/abency. It connects Claude to a marketing agency so that every brand the agency handles can be managed in natural language through one connection, with no dashboard to open. The listing is written in Spanish and carries the tagline "Gestiona todas las marcas de tu agencia desde Claude", which translates as "manage all your agency's brands from Claude".